The `event_deltas[]` query parameter works on the thread event stream of a Claude Managed Agents session, just as it does on the session-level stream. The thread endpoint is:

```
GET /v1/sessions/{session_id}/threads/{thread_id}/stream
```

Adding the parameter there previews a subagent's text while the model is still generating it. Each connection previews only the thread that it is reading. Thread streams gained this support on July 22, 2026.